**Annotated listing: the last lines of a Python async tool program for the Claude Messages API**

With async tools, a slow tool call gets a *running* result at once and its final result later, so a loop can stop while calls are still open. Anthropic's Python tutorial program, which calls the Messages API directly because the SDK's tool runner doesn't support async tools, closes those calls like this:

```python
def end_running_calls() -> None:
    unsent = take_finished(0)
    stopped_text = (
        "This tool call was stopped before it finished. Its outcome is unknown."
    )
    for tool_use_id in running:
        unsent.append(
            {
                "type": "tool_result",
                "tool_use_id": tool_use_id,
                "content": f"{packages[tool_use_id]}: {stopped_text}",
                "status": "failed",
            }
        )
    running.clear()
    packages.clear()
    stop.set()
    executor.shutdown(wait=False, cancel_futures=True)
    if unsent:
        add_results(unsent)


try:
    run_loop()
finally:
    end_running_calls()
```

1. **`take_finished(0)`** gathers, without waiting, the final results that the loop never sent.
2. **The `for` loop** ends every call left in `running`. Each `tool_result` carries the call's `tool_use_id` and `"status": "failed"`. Its text opens with the package name, which identifies the work, and then says that the outcome is unknown.
3. **The two `clear()` calls** empty the tracking state.
4. **`stop.set()` and `executor.shutdown(wait=False, cancel_futures=True)`** stop the background work itself.
5. **`add_results(unsent)`** writes both kinds of result into `messages`, the conversation history.
6. **`finally`** makes all of this happen however `run_loop()` exits, including after a failed request or an error during a wait.

No line calls `client.messages.create`, so Claude sees none of these results yet. The tutorial program exits and discards `messages`. An application that intends to send the conversation again should save `messages` immediately after `end_running_calls()` finishes, and it should do so even when the loop failed.